**A forwarded link that won't open**

A coworker forwards Aiko, who works in finance, a claude.ai link to a venue comparison that the events team made with Claude in their Slack channel. She clicks it and can't see the page.

The link points to a Claude Tag artifact, a web page that a Claude session published from a Slack channel. Holding the link isn't enough: someone who has neither access to the source channel nor a share of the page can't view it.

If Aiko is signed in to the organization, she can select **Request access**. A member of the events channel who has a Claude account in the organization can then approve or decline the request under the page's **Share** button. A channel member without such an account can't make that decision, so Aiko's request needs a teammate who has one.